**Q: I assume our OpenTelemetry collector has to be added to `allowedEgressHosts` before Claude Desktop on 3P can send telemetry to it. Right?**

That step isn't needed. The telemetry export in Claude Desktop on third-party (3P) isn't checked against the agent egress allowlist, so the host in `otlpEndpoint` doesn't need an entry in `allowedEgressHosts`.

The place where the host does have to be allowed is your perimeter firewall. If `otlpEndpoint` is `https://otel-collector.example.com:4318`, allow the host `otel-collector.example.com` there so that devices can reach the collector. If the collector can't be reached, the app drops the affected telemetry batches and keeps running, so confirm delivery by sending a message in the app and checking the collector's own request logs.